**OpenTelemetry guidance in Claude Code's `claude-api` skill**

The `claude-api` skill in Claude Code was extended in version 2.1.301, released October 15, 2026, with guidance on OpenTelemetry tracing. Part of the added material dealt with trace destinations and how to set them up using the `ant` CLI, a command-line tool.